**A read-only command with `$` or brackets needs permission**

Being read-only is not enough for a Bash command to run unapproved in an Agent SDK app or in Claude Code GitHub Actions if it uses shell syntax like brackets or `$`. Version 2.1.347 of Claude Code (December 14, 2026) introduced this requirement as a breaking change. Such a command can proceed with the app's permission, or with a matching `Bash` allow rule.